One member's heavy week with Claude or Claude Code can bring usage to a halt for all colleagues on a self-serve Claude Enterprise plan. The cause is the shared credit balance: credits are bought upfront and the whole team spends from the same pool. Nobody can continue after it reaches zero until an Owner buys additional credits. Watching consumption and setting spend limits, which cap what a user or the organization can spend, are the ways to manage that risk.